**Bash hook scripts on Windows need Git Bash**

On Windows without Git Bash, a shell-form Claude Code hook with no `shell` set runs in PowerShell, where a script written for Bash can fail. Two remedies exist: install Git for Windows, or set `CLAUDE_CODE_GIT_BASH_PATH` when Git Bash is present in a location Claude Code doesn't detect. A new session must follow the change. Apply this same fix when a Bash hook fails with the error `PowerShell started no program`.